**At what moment does the Anthropic SDK actually open my identity token file?**

At exchange time. The SDK opens the path in `ANTHROPIC_IDENTITY_TOKEN_FILE` lazily, when it performs the Workload Identity Federation token exchange. As a result, a path that doesn't exist surfaces as a file-not-found error on the first request, later than you might expect from a configuration mistake. Two checks resolve it: confirm that the projected-token volume holding your identity provider's JWT is mounted, and confirm that the variable's value matches where the file really is, for example `/var/run/secrets/anthropic.com/token`.